# Shell lab: building the preview URL for a Claude Managed Agents session

This lab assembles, in a shell, the URL that asks a Claude Managed Agents session stream for event deltas, which are live previews of agent output. Assume `API_BASE` holds your API host and `SESSION_ID` a session's ID. Requests need the beta header value `managed-agents-2026-04-01`. The feature is in beta on the Claude API, Amazon Bedrock, Claude Platform on AWS, and Claude Models on Google Cloud (Anthropic managed).

**Step 1: one event type, encoded brackets.** The query parameter is `event_deltas[]`, and `%5B%5D` is the percent-encoding of its brackets.

```bash
URL="$API_BASE/v1/sessions/$SESSION_ID/events/stream?event_deltas%5B%5D=agent.message"
```

**Step 2: the same request with literal brackets.** Shells treat `[]` as a glob pattern, so keep the URL inside quotes wherever you use it.

```bash
URL="$API_BASE/v1/sessions/$SESSION_ID/events/stream?event_deltas[]=agent.message"
```

**Step 3: both event types.** Repeat the parameter for each type.

```bash
URL="$API_BASE/v1/sessions/$SESSION_ID/events/stream?event_deltas%5B%5D=agent.message&event_deltas%5B%5D=agent.thinking"
```

Expect different output from the two types. An `agent.message` preview is an `event_start` followed by `event_delta` events holding text. An `agent.thinking` preview is an `event_start` alone, telling you a thinking block has begun. No deltas come after it, and the buffered `agent.thinking` event that wraps it up marks progress without containing any thinking.

**Step 4: provoke an error.** Change the value to `session.status_running`. The response is a 400, since `agent.message` and `agent.thinking` are the only accepted values. Sending more than 100 values also yields a 400.

**Step 5: open a second stream without the parameter.** It receives no previews, because the opt-in belongs to the connection that passed it.